**A coworker built a plugin and shared it with the team. Can I point our CI at it and release new builds automatically?**

Not while it is member-owned. A release pipeline on the Plugins API, where CI uploads each tagged build and decides when members get it, works only for an organization-owned plugin. That plugin must also live in a `manual` marketplace, because a marketplace synchronized from Git accepts no uploads. For credentials, use an Enterprise Admin API key that holds both `read:plugins` and `write:plugins`: the pipeline reads versions with `GET` calls and uploads or promotes them with `POST` calls. The Plugins API is available to Claude Enterprise organizations only. Claude Platform (Claude Console) organizations and organizations with HIPAA readiness enabled cannot use it.